**Context overflow behind a Claude apps gateway**

Suppose Claude Code reaches its model through a Claude apps gateway, and the cloud upstream refuses a request that is larger than the context window, using that provider's own error format. The gateway signals the condition with a token, and Claude Code responds to it exactly as it would to `Prompt is too long`. Versions earlier than v2.1.228 did not know the token, which meant auto-compact stayed idle when it arrived. The gateway's text for this case is `capability_rejected: prompt_too_long`.